**I used to prefill the Assistant turn to skip Claude's chatty intro. How tightly can a sample format alone hold the reply?**

Prefilling is not supported on Claude 4.6 and later models or on Claude Mythos Preview; the replacements there are structured outputs, on models that support it, or system prompt instructions.

As for samples, Anthropic's market-intelligence example uses no prefill. The prompt shows one `<competitor>` block and asks for AcmeGiant and AcmeDataCo. Claude's reply in that example is two `<competitor>` blocks and nothing else, with no introductory text. The tags match the sample and keep its order: `<name>`, `<overview>`, `<swot>`, `<strategy>`. Although the placeholder says only "- Bullet points", each SWOT category (strengths, weaknesses, opportunities, threats) came back with three bullets for both companies.